**Logging the model name from settings**

*Our eval logs copy the model string from the app's settings into every result row. Doesn't that already document which Claude model was tested?*

It documents what you asked for, which is a different fact from what answered. The evidence of which model served a Claude API request is the `model` field in the response. `/claude-api hillclimb` makes this a check before round 1: run a single smoke case, meaning one quick trial request through the eval, and read `model` from what comes back. The danger is silent server-side substitution. If it happens unnoticed, every comparison in the hill-climb is invalid, and logs copied from config will not reveal it.